**When the install won't happen within a day**

If an engineer plans to deploy a Claude Enterprise MCP tunnel three days after the Owner creates the setup token, a token left at its default will already have expired, because that default is 1 day. The Owner can pick 7 days instead. Connect tokens also get their lifetime at creation, and their expiry date needs recording for later tracking. Both choices are made with the **Expires in** selector in claude.ai.